Take the 18 models that the Claude API lists for keep-tail compaction and remove Claude Mythos Preview. The 17 that remain can summarize earlier messages and keep the latest turns verbatim, in beta on the Messages API, on two further platforms that use one and the same list. An application that relies on this feature with Mythos Preview has no listing on either of them, while any other model from the Claude API list carries over. The two platforms are Claude Models on Google Cloud (Google managed) and Microsoft Foundry (hosted on Anthropic).